To get a crossword-clue generator working quickly, a student pastes her secret key straight into the Ruby file and has to remember to remove it before each commit.

The Anthropic Ruby SDK makes that chore unnecessary. For local development with Claude Managed Agents, the preferred form is `Anthropic::Client.new` without arguments, and the key is not hardcoded. This client resolves credentials from `ANTHROPIC_API_KEY`, `ANTHROPIC_AUTH_TOKEN` or an `ant auth login` profile.

```ruby
require "anthropic"

# Preferred for local development
client = Anthropic::Client.new

# Only when a specific key must be injected
client = Anthropic::Client.new(api_key: "your-api-key")
```

The `api_key:` form is reserved for cases where a specific key must be injected, and her project is not one of them. She sets `ANTHROPIC_API_KEY` and deletes the pasted string. If she signs in with `ant auth login` instead, the client never renews that sign-in, through at least gem 2.22.0.